A fundraising coordinator needs a report to answer a question from a corporate donor. He cannot write code, so his request waits until someone technical has time for it. He wants to know whether people in his position elsewhere have found a way to get such answers themselves.

Emily Joy, a director on the corporate partnerships team at the humanitarian organization Prosper Global, described that change at her own workplace. In the Prosper Global customer story on claude.com, she said that with Claude, staff without developer skills "are now able to run reports and get those questions answered that they would not have been able to self-serve before." Her observation is about who can do the work: employees who are not developers can now produce the reports themselves. She also pointed to "the work that Claude has enabled that just wouldn't have been possible before."